**Choosing the request form for List External Storage: Claude API or Claude Platform on AWS**

The beta List External Storage endpoint, `GET /v1/organizations/external_storage`, returns an organization's External Storage sorted newest first. There are two request forms, one for the Claude API and one for Claude Platform on AWS. The path is identical, and both examples send `anthropic-version: 2026-10-21` and the beta header `anthropic-beta: efs-2026-10-01`. The host and the authentication differ.

**If you call the Claude API,** use `api.anthropic.com` and put the API key in an `Authorization: Bearer` header:

```bash
curl https://api.anthropic.com/v1/organizations/external_storage \
    -H 'anthropic-version: 2026-10-21' \
    -H 'anthropic-beta: efs-2026-10-01' \
    -H "Authorization: Bearer $ANTHROPIC_API_KEY"
```

**If you use Claude Platform on AWS,** target the regional host and sign the request with SigV4, the AWS request-signing scheme, in place of a Bearer key:

```bash
curl https://aws-external-anthropic.$AWS_REGION.api.aws/v1/organizations/external_storage \
    -H 'anthropic-version: 2026-10-21' \
    -H 'anthropic-beta: efs-2026-10-01' \
    --aws-sigv4 "aws:amz:$AWS_REGION:aws-external-anthropic" \
    --user "$AWS_ACCESS_KEY_ID:$AWS_SECRET_ACCESS_KEY" \
    -H "x-amz-security-token: $AWS_SESSION_TOKEN" \
    -H "anthropic-workspace-id: $ANTHROPIC_AWS_WORKSPACE_ID"
```

The Claude API command needs one variable, `ANTHROPIC_API_KEY`. The AWS command draws on five. `AWS_REGION` appears twice, in the hostname and in the `--aws-sigv4` string. `AWS_ACCESS_KEY_ID` and `AWS_SECRET_ACCESS_KEY` are joined by a colon in `--user`. `AWS_SESSION_TOKEN` fills the `x-amz-security-token` header, and `ANTHROPIC_AWS_WORKSPACE_ID` fills `anthropic-workspace-id`.